The `anthropic::types::beta` path in Anthropic's Rust SDK contains one module per Claude Managed Agents (beta) resource, and a resource's types sit in its own module. Types for `client.beta().vaults()` are in `anthropic::types::beta::vaults`, agent types are in `anthropic::types::beta::agents`, and environment types are in `anthropic::types::beta::environments`.

```rust
use anthropic::types::beta::agents::AgentCreateParams;
use anthropic::types::beta::environments::EnvironmentCreateParams;
```

Exact type and method names are listed in the crate's `api.md` and in its source code. Look a binding up there instead of guessing at it.